**Telling the API which Plugin's versions to list**

The Plugin is identified in the URL path of a version-list request. An ID string beginning with `plugin_`, such as `plugin_01JyHfbRkZvD1gW7oTqXc3Ne`, goes between `/v1/organizations/plugins/` and `/versions`. That slot is the `plugin_id` path parameter of the List Plugin Versions endpoint, which belongs to Anthropic's Plugins API and can be called only by Claude Enterprise organizations without HIPAA readiness enabled.